**Feels like a deadlock: replacing our MCP tunnel's CA halted at the limit, but I read you can't revoke during a replacement. How do I get out?**

On a Claude Enterprise MCP tunnel, a certificate authority (CA) replacement that stopped at the limit of two CAs doesn't count as under way. An Owner can therefore still revoke a CA that no install uses, once the installs pass a tool call test on the CA that stays.

If each non-revoked CA under **Certificates** is on your in-use list, revoke nothing. Make room by removing a cluster or host whose CA isn't shared with another install. When none qualifies, or the tunnel has just one install, contact your Anthropic account team. Research preview tunnels require release 3.0.0 or later here.